Before planning an agent that clicks through webpages in a browser your application operates, check where that agent will run. A Messages API request can include the toolset that provides member tools such as `navigate` and `left_click`. An agent built on Claude Managed Agents can't use it at present. The feature with this limit is Claude Platform's browser use tool, `browser_toolset_20260801`, which is currently unavailable in Managed Agents.